**Tool use: Claude's path to outside APIs**

Tool use is the Claude Platform mechanism for connecting Claude to systems beyond the conversation. A developer gives Claude tools, and those tools let it call external services and APIs from within the Messages API. The Messages API provides direct model prompting access and suits custom agent loops and fine-grained control, and tool use is how an application built on it lets Claude reach another service.